Approval flows and suggested edits are mechanisms that humans already understand, and they can give people a familiar way to work with AI agents. Notion Product Manager Eric Liu cited them when he explained how he sees Notion's position, which he summed up as being "the translation layer to agents." The description came in the context of Notion's agent orchestration built on Claude Managed Agents.